# Worked example: a coding agent with approval on agent toolset calls

A developer is building a coding agent on Claude Managed Agents with the Python SDK. She wants to approve each agent toolset call herself and let the server judge calls to an MCP server. Both goals are met with permission policies, which control which tool calls can run. The feature is offered in beta on the Claude API, Amazon Bedrock, Claude Platform on AWS, and Claude Models on Google Cloud (Anthropic managed). She uses the Claude API.

```python
agent = client.beta.agents.create(
    name="Coding Assistant",
    model="claude-opus-5-6",
    mcp_servers=[
        {"type": "url", "name": "github", "url": "https://mcp.example.com/github"},
    ],
    tools=[
        {
            "type": "agent_toolset_20260401",
            "default_config": {"permission_policy": {"type": "always_ask"}},
        },
        {
            "type": "mcp_toolset",
            "mcp_server_name": "github",
            "default_config": {"permission_policy": {"type": "auto"}},
        },
    ],
)
```

The first entry uses `default_config.permission_policy` to place every tool in `agent_toolset_20260401` under `always_ask`, so each call waits for her. The second puts the MCP server's tools under `auto`, where the server allows a call, denies it or asks her. That policy extends to tools the MCP server adds later, with no edit to the agent.

Later she decides that the agent shouldn't have one of its tools. A policy would only govern when that tool runs, so she disables the tool to remove it entirely.

After testing, her session transcripts are still there. Sessions are stateful resources, and transcripts persist until she deletes them. Managed Agents isn't eligible for zero data retention (ZDR), apart from self-hosted Managed Agents under Legacy ZDR.